To see what happened in one particular thread of a Managed Agents session, such as the messages a user sent and the agent's replies, a developer sends a GET request to `/v1/sessions/{session_id}/threads/{thread_id}/events` on the Claude API. That route is named List Session Thread Events. It is in beta, and its results are scoped to the thread named in the path.